The `fto-triage` skill in Anthropic's claude-for-legal repository (ip-legal plugin) has a specific next step for ambiguous claim charts. When the elements of a patent claim cut both ways, or when claim construction, meaning how a claim term is read, is dispositive, the skill recommends a full freedom-to-operate (FTO) study by registered patent counsel. It adds a direct warning for this case: "Do not launch on this triage."